# Worked example: resolving a channel's Claude Tag settings

In Claude Tag, whose API is in beta for Claude Enterprise organizations only, each setting is inherited independently across three levels. Suppose that an ordinary Slack channel has these stored values:

| Setting | Slack defaults | Workspace | Channel |
| --- | --- | --- | --- |
| `enabled` | not set | `false` | `true` |
| `instructions` | "Be concise." | "Use metric units." | "Answer build questions." |
| `model` | not set | `opus` | not set |
| `environment_id` | an `env_` ID | not set | not set |
| `guest_policy` | not set | not set | not set |

**`enabled` resolves to `true`.** The channel is the nearest level, so Claude is on there although the workspace turns it off. With no level setting it, the result would also be `true`.

**`model` resolves to `opus`.** Overriding `enabled` didn't detach the channel from its workspace, so it inherits the workspace's model line. Had no level set a model, the value would be `null`, which means the product's default model.

**`environment_id` resolves to the `env_` ID.** This setting decides where sessions run, and the Slack defaults are the nearest level with a value. A self-hosted runner pool ID (`ccpool_`) would resolve the same way. Without any value, it's `null`.

**`guest_policy` resolves to `{"type": "restrict"}`.** It normally takes the nearest level's object, but no level says what Claude does while a Slack guest is present, so the fallback applies.

**`instructions` combines all three levels**, broadest first and separated by blank lines:

```text
Be concise.

Use metric units.

Answer build questions.
```